**Worked example: a teacher practices Description and Discernment**

Consider a fourth-grade teacher taking "AI Fluency for pK–12 educators" on Claude Academy. The course is built on the 4D Framework of AI Fluency, which joins four interconnected competencies named Delegation, Description, Discernment and Diligence. This example follows two of them at work.

Before anything else, the teacher lines up an AI tool, since the course recommends having one for hands-on practice. She picks Claude.ai, which is the tool shown in the course's examples, although any AI tool would have worked.

Her first piece of groundwork is context. The course asks learners to articulate their values, goals and constraints so that each future AI interaction starts from the right context. It also has them build a reusable context document that captures their role, their students and their goals. The teacher writes hers once and keeps it for later collaborations with AI.

Next she turns to differentiated instructional materials, a task for which the course teaches the Description-Discernment loop. The loop pairs two competencies in order to create high-quality outputs, and learners use it both to create materials and to evaluate them. The teacher practices context-rich prompting by asking for several versions of a reading activity and supplying the context she prepared. She then practices critical evaluation by examining what comes back against her goals for her students.

Context-rich prompting and critical evaluation are both skills that the course has learners rehearse on everyday tasks like this one.